Preparing for an investment committee meeting, a private equity associate wants members to see where each company's valuation ratios sit within the peer range. The comps-analysis skill in the market-researcher plugin of Anthropic's financial-services GitHub repository has Claude give the valuation section the same statistics block as the operating section: Maximum, 75th percentile, Median, 25th percentile and Minimum for every metric. The operating section's example formulas show the structure:

```
[Leave one blank row for visual separation]
- Maximum: =MAX(B7:B9)
- 75th Percentile: =QUARTILE(B7:B9,3)
- Median: =MEDIAN(B7:B9)
- 25th Percentile: =QUARTILE(B7:B9,1)
- Minimum: =MIN(B7:B9)
```

One blank row separates the company data from the statistics, and the skill says not to add a "VALUATION STATISTICS" header row. Its reason for quartiles is that they show distribution, not just an average: a 75th percentile multiple indicates what "premium" companies trade at.